**The initialization effect in the Zoom plugin's React example**

The first `useEffect` in the Zoom plugin's React example for the Zoom Video SDK (anthropics/knowledge-work-plugins) has an empty dependency array, which makes it a mount-only effect. It creates a client with `ZoomVideo.createClient()`, initializes it with `init('en-US', 'Global', { patchJsMedia: true })`, and saves it in component state through `setClient`. Its cleanup function calls `ZoomVideo.destroyClient()`.

```typescript
useEffect(() => {
  const init = async () => {
    const zmClient = ZoomVideo.createClient();
    await zmClient.init('en-US', 'Global', { patchJsMedia: true });
    setClient(zmClient);
  };
  init();
  
  return () => {
    ZoomVideo.destroyClient();
  };
}, []);
```